**`FederationRule` object**

`FederationRule` is a Claude API object that represents an authorization rule binding an external OIDC (OpenID Connect) identity to Anthropic. The rule evaluates its match conditions and mints an OAuth access token for the target that it resolves. That token is scoped to a single workspace in which the rule is enabled. Get Federation Rule, `GET /v1/organizations/federation_rules/{federation_rule_id}`, returns one such object when given its ID.